**Q: When people say "context" in Claude Cowork, they just mean the prompt I type, don't they?**

The prompt is only one part of it. Anthropic defines context as the information Claude works from, and in Claude Cowork, its agentic AI system for knowledge work, that covers three things. The first is your prompt. The second is whatever files and folders you've shared. The third is any tools you've connected, such as Asana, Hubspot, Jira, Slack or others. This definition appears in Anthropic's July 16, 2026 article "Working with Claude Fable 5 in Claude Cowork."